**Worked example: from findings to a saved monthly report**

Suppose a business owner using Anthropic's Small Business plugin asks for sales by location versus last year, every month. The plugin's report-builder skill has pulled and checked the numbers, and now it guides how Claude finishes the run.

**Writing the summary.** The skill's rules put numbers ahead of words, so "sales were strong" gives way to "USD 43,200, up 8% versus last year." The comparison is attached because a figure without a baseline is a missed insight. The outlier gets named: "Portland is down 22%, the only location below last year" beats "results were mixed." Claude stops at three findings and leaves the remainder to the XLSX workbook. All reporting skills in the plugin use these same rules.

**Saving the definition.** Claude appends the report's spec (its metrics, grouping, comparison, period and cadence) to `reference/saved_reports.md` with the creation date and cadence. This step is what makes the report recurring. The skill folder is read-only in most installed runtimes, so if the write fails, the definition goes to `report-definitions.md` in the owner's working directory and Claude says where it went. A save that fails silently counts as the same bug as never saving.

**Confirming the cadence.** Because the owner asked for a schedule, one line covers it: "Saved. I'll run this the first Monday of each month." No separate command is needed, since scheduling is a property of the skill.

**Offering what comes next.** After one line saying the report ran and the definition is saved, Claude offers the most relevant next step, with at most two others. If the report raised a cash question, `cash-flow-snapshot` fits. `/report-pack` wraps the report in context on a cadence, and `business-pulse` gives the picture around the numbers. An offer declined this session is never repeated.